A developer adds backup models to a recipe assistant so that refused requests get a second try. The first test fails with a 400 `invalid_request_error`:

```text
fallbacks: Extra inputs are not permitted
```

The `fallbacks` field is part of server-side fallback, a beta feature on the Claude API and on Claude Models on Google Cloud (Anthropic managed) that retries a refused request on another model. This message has two possible causes.

The request may carry no accepted `server-side-fallback` beta. Sending the beta header `server-side-fallback-2026-07-01` resolves that.

Alternatively, the platform that the assistant calls doesn't take the field at all. In that case the developer should use client-side fallback, where the retry happens on the application's side.